`resource_count` and `share_count` are numeric fields of the `org_user_shares_retained` activity in the Claude Compliance API feed (GET `/v1/compliance/activities`). That activity is recorded when a member's shares were kept after the member left or was removed from the organization. `resource_count` is the number of distinct resources the member had shared that are still shared. `share_count` is the number of shares kept across those resources, with one share per audience a resource is shared with. Both are counted up to the same fixed limit, so each is a lower bound when `truncated` is true.